A place on Anthropic's Enterprise Frontier Safeguards (EFS) eligibility list makes a customer eligible, provided the customer has a direct agreement with the platform. That customer has nothing to complete with Anthropic. The listing stops short of EFS approval, however. Two things still have to happen: the platform marks the customer's user profile as eligible, and Anthropic makes its decision on that profile.